# Troubleshooting a templated resource in the MCP Inspector

These notes apply to a Model Context Protocol (MCP) server written with the MCP Python SDK. The resource under test is templated, meaning that its URI contains a parameter. `mcp` is the server object and `docs` is a dictionary of documents.

```python
@mcp.resource(
    "docs://documents/{doc_id}",
    mime_type="text/plain"
)
def fetch_doc(doc_id: str) -> str:
    if doc_id not in docs:
        raise ValueError(f"Doc with id {doc_id} not found")
    return docs[doc_id]
```

**"I need a way to try the resource."** Use the MCP Inspector, a testing tool with a web interface. Run `uv run mcp dev mcp_server.py` to start the server, then navigate to the web interface.

**"The resource is missing from the Resources section."** That main section lists direct resources, the ones with static URIs. A resource whose URI has a parameter, such as `fetch_doc`, is listed under "Resource Templates".

**"I can't tell how the ID reaches my function."** The SDK parses the parameter from the URI and supplies it as a keyword argument. The placeholder `{doc_id}` maps to the argument `doc_id`, so check that the URI and the function signature use the same name.

**"The function raises `Doc with id ... not found`."** This is the function's own `ValueError`, raised when the requested `doc_id` is not a key in `docs`. Retry with an ID that exists, and the function returns `docs[doc_id]`.

**"I don't know what shape the response has."** Click the resource in the Inspector to test it and see the exact response structure that the server returns.